**`gen_ai.usage` token attributes: which Claude spans to sum**

`gen_ai.usage.input_tokens` and `gen_ai.usage.output_tokens` can appear on several OpenTelemetry spans that belong to the same Claude API request, so only certain spans go into a total.

| Emitted by | Span | Include it |
| --- | --- | --- |
| API | `anthropic.model_request` | Yes |
| API | `anthropic.compaction` | Yes |
| API | `anthropic.session.outcome_evaluation` | Yes |
| SDK | `anthropic.messages.create`, kind `CLIENT` | Only for requests that have no API spans |

Leave every other span out of the sum, even when it carries usage attributes.